MYOB, as a ledger for the business-pulse skill in Anthropic's Small Business plugin, is read with three tools. Claude first resolves the financial year with `myob_get_financial_year_dates`, then calls `myob_get_profit_loss` for month-to-date revenue and the profit and loss trend. Receivables and overdue amounts come from `myob_get_outstanding_customer_balances`. The skill notes that no cash balance exists in MYOB, so the cash line of the report is left as "not available from MYOB".